Minutes on a routing and hours on the matching actuals are left exactly as they are in the consolidated dataset: each of the two rows receives a flag, and no conversion takes place. The broader principle is that quantities whose units disagree across sources are flagged and never added together. Claude gets both instructions from `data-consolidate`, the Claude for Manufacturing skill that builds one working dataset out of a plant's exports and connectors.